Months into the term, an adjunct writing instructor heard that his university manages the Claude account it gave him, and he wondered whether this was a recent change nobody had announced. For Claude for Education accounts, the details about data access and control are shared with the user when the account is set up, so he received them at the start. Those details include that the university organization's designated Primary Owner manages the account and all associated data, and that Primary Owner Data Exports, Audit Log, and Thumbs Feedback are disabled by default unless the Primary Owner requests and enables access through Anthropic support. If he no longer remembers what he was shown at setup, he can bring his questions to his university's administrator or administrators.